**Skills in the Claude in Chrome side panel**

A skill is the current way to reuse instructions in Claude in Chrome. The user saves the instructions as a skill, then types "/" in the side panel to run it. Shortcuts are the older mechanism for the same purpose, and they work only in the classic side panel on Team and Enterprise plans.